`cache_creation.ephemeral_5m_input_tokens` and `cache_creation.ephemeral_1h_input_tokens` are the two cache-write counts in a row of `GET /v1/organizations/analytics/usage`, an endpoint of Claude Platform's Usage and Cost Analytics API. They sit beside two other input fields: `uncached_input_tokens` for input that did not come through the prompt cache, and `cache_read_input_tokens` for input read from it. The remaining field, `output_tokens`, counts generated tokens. These are the quantities that cost levers such as prompt caching and output-token hygiene act on.